Research, deal work, underwriting, claims, model reviews, and month-end close were the kinds of work in which financial services firms were running Claude as of May 5, 2026, according to Anthropic. By the company's account, most firms did not rely on a single Claude product for this but used more than one. These claims appear in the article "Deploying Claude across financial services."